**We connected several MCP servers to `claude-opus-5-6` through the Messages API, and we maintain two of them ourselves. How does Claude decide which tool to call, and what can we change on our side?**

When the MCP connector (beta) exposes many tools, Claude, including `claude-opus-5-6`, chooses among them by their names and descriptions. On the servers you maintain, the descriptions are the thing to improve, because clear and specific ones raise selection accuracy.

Say what each tool does in concrete terms. As an illustration, "Searches open bug tickets by keyword" gives Claude more to match against a user's request than "Searches data" does. If your total has grown to dozens of tools across servers, also consider enabling `defer_loading` with the Tool search tool, which surfaces only the relevant tools for each query.